**Q: I'm a founder, not a lawyer. I figure the ip-legal plugin locks me out of drafting and the serious features?**

It doesn't lock anything. The cold-start-interview skill of the ip-legal plugin (Anthropic's claude-for-legal repository) tells non-lawyer users, once rather than on every output, that they can use every feature: research, review, drafting and tracking. Two things change. First, outputs are framed as research for attorney review rather than verdicts, so instead of "send the C&D" (a cease-and-desist letter) you get the draft, the factors cutting both ways and questions to ask before sending. Second, the plugin pauses before steps with legal consequences: sending an assertion letter, filing a takedown, filing a mark or making a clearance call. It asks whether you've reviewed with an attorney and prepares a short brief for that conversation.